**We run Claude Opus 5.6 on both the Claude API and Amazon Bedrock. Is a schema mismatch reported the same way in both places?**

It isn't. In the rare case that a structured outputs or strict tool use response doesn't match your schema, Claude Opus 5.6 can return the stop reason `schema_enforcement_failed`. Amazon Bedrock returns an error instead, so your code needs to cover both paths.

The stop reason will be new to your code if you're migrating from Claude Opus 5.5, Opus 5, Opus 4.8, 4.7, 4.6, 4.5 or 4.1, or from Claude Sonnet 5.5 or Sonnet 5, because those models don't return it. Move to the latest version of your SDK, and update the code that reads responses to handle it.